Democratizing AI access without giving up trust and safety is the vision TELUS holds, and one of its executives saw Anthropic as a match for it: "Their commitment to building reliable, ethical AI aligns perfectly with our vision for democratizing AI access while maintaining trust and safety." The speaker, who also described the Anthropic partnership as invaluable, was TELUS Chief AI Officer Jaime Tatis, quoted in Anthropic's TELUS customer story.